**Why "look at the PRs" is too vague for an unattended run**

Olga, an engineering manager, drafts a recurring job for Claude Code with the instruction "look at the PRs." In a live conversation she could clarify which pull requests she means and where the feedback should go. On a timer, nobody is there to answer.

A scheduled task in Claude Code runs autonomously, so it can't ask clarifying questions. The prompt has to be explicit about two things: what success looks like and what to do with the results. A prompt that does both reads like this:

```text
Review open PRs labeled `needs-review`, leave inline comments on any issues, and post a summary in the `#eng-reviews` Slack channel.
```

This version names which PRs are in scope, what Claude should produce for each issue, and where the summary goes.